Non-deferred tools are the definitions in a Claude API request that lack `defer_loading: true`, so they are in context without a search. When the tool search tool is enabled, the recommended practice is to leave the 3–5 most frequently used tools non-deferred. The less common tools can be marked as deferred, and Claude finds and loads them on demand through a search of the catalog.